**If a Claude Admin API call to deactivate a key or drop someone from a workspace fails halfway through a batch, what state am I left in?**

Whatever that request was meant to revoke is still live. A failed removal leaves the access in place, so check that every access-removing request succeeded, one by one, and don't judge by whether the batch finished.

For a key deactivation with the Anthropic Python SDK, read the status that comes back:

```python
import anthropic

client = anthropic.Anthropic()

api_key = client.organization.api_keys.update(
    "apikey_01Rj2N8SVvo6BePZj99NhmiT", status="inactive"
)

print(f"status: {api_key.status}")
```

Give the same attention to `client.organization.users.remove` and `client.organization.workspaces.members.remove`. Record each failure and treat that person or key as still having access until a later request succeeds.